Roughly 2.5M Unicode characters, or around 555k words, is the amount of text that fills 1M tokens on the tokenizer introduced with Claude Opus 4.7 and in current use. An estimate of 750k words per 1M tokens belongs to models that came before it and would overstate the capacity. One model with a context window of this 1M size is Claude Sonnet 5.5, which reads text and images and replies in text.